**Activating an Agent Skill: send the whole `SKILL.md` or strip the header?**

Either is fine, as both approaches work in practice. A `SKILL.md` file contains YAML frontmatter (metadata fields such as `name` and `description`) plus a markdown body that holds the instructions. On activation, an agent that supports Agent Skills has two options for what the model sees:

- **Full file:** the entire `SKILL.md`, YAML frontmatter included.
- **Body only:** your harness parses the file, removes the frontmatter, and returns just the markdown instructions.

In both cases the model gets the skill's instructions. The difference is whether the metadata arrives with them.